**Q: I'm reading MCP traffic logs and see the same tool call twice with different ids, with a roots request in between. Is the client misbehaving?**

No, that is the normal roots exchange in Model Context Protocol (MCP) version `2026-07-28`. Roots are the directories and files a client exposes to a server as relevant, and fetching them takes three messages:

1. The client sends `tools/call` (id 1).
2. The server replies with an `InputRequiredResult` containing a `roots/list` request.
3. The client sends `tools/call` again under a new id (id 2), this time carrying `inputResponses` with the roots plus the `requestState`.

So the second call is the retry that delivers the roots. The Roots feature is deprecated as of `2026-07-28`, and new implementations SHOULD NOT adopt it.